**When an application cannot leave the tool decision to Claude**

A tweet analyzer needs sentiment scores for each tweet, not a friendly reply or an arithmetic result. Both unwanted outcomes appeared in a Claude Cookbook example where Claude Haiku 5.5 received bare tweets, a sentiment tool and a calculator tool, and was free to choose under the Claude API's default `auto` mode. Forcing the sentiment tool produced a call to it each time. The setting for this need is `tool_choice` with type `tool`, written in Python as `tool_choice={"type": "tool", "name": "print_sentiment_scores"}`. Forcing works on Claude Haiku 5.5 but draws a 400 error from Claude Opus 5.5, Claude Sonnet 5.5 and Claude Fable 5.1.